Approval with `policy_reloaded: true` is the signal an agent needs before it repeats a request that NVIDIA OpenShell policy denied. Until its policy proposal has been approved with that value, the agent holds off and does not send the denied request again. The rule closes the procedure for `policy_denied` failures given in the `openshell-policy-advisor` skill, titled "OpenShell Policy Advisor".